The material-contract-schedule skill, in the corporate-legal plugin of Anthropic's claude-for-legal repository, treats the purchase agreement's definition of "Material Contract" as controlling. That definition is made up of prongs, the separate conditions that can make a contract material. The skill tells Claude to apply the definition mechanically, so that every contract meeting any prong goes on the material contracts disclosure schedule.